**An `ask` showed up, but nothing in my setup says `always_ask`. Bug?**

*I grepped our whole config. We use `auto` for our Claude Managed Agents tools, and yet the Go client logged a paused tool call this morning.*

That's expected behavior. The `ask` value of `EvaluatedPermission` on a stream event has two causes: the tool call falls under `always_ask`, or it falls under `auto` and got no determination. Either way the call pauses until your client decides. So a client running on `auto` still needs this check in its loop over the Go SDK's `client.Beta.Sessions.Events.StreamEvents` stream:

```go
if current.EvaluatedPermission == anthropic.BetaManagedAgentsAgentEvaluatedPermissionAsk {
    // decide, then send an OfUserToolConfirmation event
}
```

Here `current` is `stream.Current()`. Ask a person or apply your own rule, and deny if nobody is attending the run.